**So these AI-native startups just let agents merge to main and trust the result?**

No. Anthropic's "The Claude Code guide for startups" (August 20, 2026) states that none of its featured startups are "having agents merge to main and hoping for the best," and that many of them operate in highly regulated industries and require strong governance frameworks. The point belongs to the guide's third rule, "Trust, but verify," which it calls the necessary corollary to Rule 2, "Automate the tedium." The rule holds that a process can't be automated unless there is a reliable means of monitoring and verifying the outcome.